# Worked Example: Reading the DCF Command's Sample Cross-Check

The DCF (discounted cash flow) command in the financial-analysis plugin of anthropics/financial-services includes an example output template filled with placeholder and sample figures, not data about a real company. The template has four parts: Comparable Companies Analysis, base-case DCF Valuation, Valuation Cross-Check and Key Assumptions. Two of them read:

```
Comparable Companies Analysis:
- Peer Group: [List of 4-6 comps]
- Median EV/EBITDA: 12.5x (range: 10.2x - 15.8x)
- Median EV/Revenue: 3.2x (range: 2.1x - 4.5x)

Valuation Cross-Check:
- DCF Implied EV/EBITDA: 13.2x (vs peer median 12.5x)
- DCF Implied P/E: 22.4x (vs peer median 20.1x)
- Terminal Value: 62% of EV (within normal range)
```

The first cross-check line compares the DCF's implied EV/EBITDA (enterprise value over EBITDA) with the peer median: 13.2x against 12.5x. That gap is small beside the case the command flags for investigation, a DCF implying 25x while peers trade at 12x. The peer median EV/EBITDA also feeds the model directly as the terminal exit multiple range, and the peers' 25th-75th percentile span sets the sensitivity analysis range.

The second line uses the peer median P/E in its assigned role, cross-checking the price-to-earnings ratio that the DCF implies.

The third line is labeled normal because the command says terminal value should be 50-70% of enterprise value, and 62% falls inside that band.

A fourth check that the command requires, implied growth against peer growth rates, has no line in this part of the template. Key Assumptions does set revenue CAGR and terminal EBITDA margin beside peer medians, reflecting the mapping in which peer median growth benchmarks revenue assumptions and peer median EBITDA margin is the terminal-year target. WACC and terminal growth complete that part.